**Underlining typos in the Claude Code prompt**

Misspelled words can be flagged with an underline while a prompt is still being typed into Claude Code. The feature relies on an installed copy of one of three programs: `aspell`, `hunspell` or `ispell`. It is optional and is controlled by a setting called `spellcheck`, which Claude Code 2.1.235 introduced on August 18, 2026.